A team wants its Claude app to cost less while quality holds, and needs terms that a search can enforce. Each candidate must keep its held-out score within a named band of the incumbent, be strictly cheaper beyond a registered margin, and show its predicted mechanism in the measurements. These adoption gates belong in the plan sign-off, where they act as the objective. Omitting cost has a measured price: 75% more per deliverable in one quality-only climb.